An irrigation controller for vineyards needs an agent that runs valve-test scripts on a computer in the pump house. The developer ships two builds, one that reaches Claude directly through Anthropic and one that goes through AWS, and he wants to know what each build must send.

Prebuilt self-hosted workers suit the job. These are the `ant` CLI and SDK (Python, TypeScript, Go) workers that claim queued sessions and run tool calls on his own hardware. On the Claude API and on Claude Platform on AWS alike, they work through the Managed Agents API, which has beta status on both. Both builds therefore need the same required beta header:

```
managed-agents-2026-04-01
```

A beta header gives access to a feature before it joins the standard API. He can keep that value in shared configuration and treat both builds as depending on a beta API.